Whether a request or file is blocked or passes without inspection is up to the organization's failure handling setting whenever the AI security server gives no valid verdict. A server that redirects, returns another non-200 status, answers too late, is unreachable, or sends a body that is too large or can't be parsed has not denied anything. Inference hooks, which are exclusive to Claude Enterprise organizations, classify each of those outcomes as a webhook failure.